**When a Claude tier stays in the cost-search grid**

Either of two findings keeps a Claude model tier among the candidates of an eval-driven cost search. One is a projection, anywhere inside the documented error band, that prices the tier at low effort below the next tier down at medium effort. The other is measured or reported evidence that the tier's lower token use per task closes the gap for this kind of workload. With both absent, the tier moves to the above-grid extension. This test is the cost-plausibility screen.